# Six mistaken beliefs about Sign in with Claude

These corrections apply to Sign in with Claude, a Beta Service whose endpoints, parameters and behavior can change. It might not be suitable for production use.

**"One toggle gets me a refresh token."** A refresh token, which yields a new ID token without returning the user to Claude, takes two changes. Turn on **Offline access** on the app's **Permissions** tab, and include `offline_access` in the `scope` of the authorization request (Step 1).

**"Users won't notice the extra scope."** They will. With `offline_access` requested, the approval page asks them to let your app keep this access without signing in again.

**"Only my app can end a refresh token's connection."** The token is part of a sign-in connection that the user can end as well as you.

**"A pushed authorization request returns 200 and a lasting URL."** In a pushed authorization request, your back end sends the sign-in values to `https://auth.claude.com/v1/oauth/par`. Success is HTTP 201 with `request_uri`, a URN such as `urn:ietf:params:oauth:request_uri:EXAMPLE`, and `expires_in` set to 600. The URN is good for 600 seconds.

**"My authentication library always verifies the ID token."** Supplying your own token request might cause the library to drop the `state` and `iss` checks on the callback (Step 2) and the ID token validation, signature included (Step 4). NextAuth.js v4 drops them. Your code must then run those checks.

**"Linking by email is safe to delegate."** A loose match can put your user in another person's account. Let a library link accounts only if it obeys every rule of the linking step, such as lowercasing just A to Z and comparing entire addresses with dots and `+` suffixes intact.